**Memo to a new teammate: what our Ruby request handler does with Claude Managed Agents**

Welcome aboard. Our handler uses the Ruby SDK's beta Managed Agents API, and it only creates sessions. The agent is persistent, so a setup step creates it once and we reuse it by ID.

That setup step declares the GitHub MCP server in the `mcp_servers:` array of `client.beta.agents.create`. An entry consists of a type, a name and an address:

```ruby
{type: "url", name: "github", url: "https://api.githubcopilot.com/mcp/"}
```

Please don't add a token to that hash. Authentication lives in a vault, an object that stores credentials, and the session attaches it through `vault_ids:`. The agent supplies the server's URL and the session supplies the credentials, so whichever vault you attach has to contain credentials for the URL that the agent declared.

For each request, the handler uploads the user's file and then opens a session that mounts it:

```ruby
require "pathname"

file = client.beta.files.upload(file: Pathname("changelog.csv"))

session = client.beta.sessions.create(
  agent: {type: "agent", id: agent.id, version: agent.version},
  environment_id: environment.id,
  async_tools: {type: "enabled"},
  resources: [
    {type: "file", file_id: file.id, mount_path: "/changelog.csv"}
  ],
  vault_ids: [vault.id]
)
```

The upload comes first because the `resources:` entry needs `file.id`. The `mount_path` value decides where the file is mounted, and `Pathname` needs its `require` line.

We pass `agent:` as a typed hash so that the call states the agent's version. The SDK also accepts the plain form, `agent: agent.id`, which you will see in shorter scripts.